**Apply Changes** and then **Save & Restart** are the two buttons an administrator clicks in Claude Desktop's configuration window after entering the Claude for Government bootstrap address, the URL that points the app at the agency's host. The app relaunches, and its sign-in screen now lists **Sign in with your organization** next to the claude.ai option. Once the sign-in has been approved in the browser, the app displays **Continue as** with the email address that signed in. The user verifies the address is theirs and clicks **Continue**.